What the user receives at the end of a Claude API skill eval is a report, and nobody should code an HTML index for it by hand. The results under `.claude/hillclimb/<flow>/` are the input, and `trajectory/scores.tsv` gets written whichever tool does the job. The two tools for it have their place in the skill's `shared/evals/report/` directory: `build-report-lite.mjs`, which is always extracted, and `build-report.mjs`, which is usually absent.